Two dates mark the end of access to a standalone Anthropic app: December 16, 2026 in general, and January 8, 2027 for Enterprise. The app in question was the Claude Science desktop app. Anyone looking for it now should look inside Claude, because Claude Science moved there from its own desktop app, and getting it means turning it on, with no installation step.